About 1,200 lines of protocol text covering the study intervention (Section 6) and discontinuation and withdrawal (Section 7) come out of the third step of Anthropic's clinical-trial-protocol skill, a step titled Clinical Protocol Intervention Details. Those two protocol sections go by themselves into a newly created file, with nothing else in it. The skill, which lives in the anthropics/healthcare repository, directs Claude to name that file `waypoints/03_protocol_intervention.md`.